**Listing several Agent Skills in XML**

Suppose an agent has found two Agent Skills, one for PDFs and one for data analysis, and its developer wants to present them to the model in XML. Each skill can become its own `<skill>` element giving the name, the description and the path to its `SKILL.md` file, with all of them wrapped in `<available_skills>`:

```xml
<available_skills>
  <skill>
    <name>pdf-processing</name>
    <description>Extract PDF text, fill forms, merge files. Use when handling PDFs.</description>
    <location>/home/user/.agents/skills/pdf-processing/SKILL.md</location>
  </skill>
  <skill>
    <name>data-analysis</name>
    <description>Analyze datasets, generate charts, and create summary reports.</description>
    <location>/home/user/project/.agents/skills/data-analysis/SKILL.md</location>
  </skill>
</available_skills>
```

This block is the skill catalog in its XML form.